Teachers who attend a colleague's AI fluency session can be given something of their own to hold. The facilitator doesn't need to create this handout, because one is already included among the materials that Claude Academy provides. In the AI Fluency for pK-12 Train the Trainer kit, the item intended for distribution to participating teachers is the learner workbook.